Lena, an IT admin at an architecture firm, tests her new Claude Code policy on a spare laptop. Her managed settings combine `allowedMcpServers`, the list of approved MCP servers, with `allowManagedMcpServersOnly`, which makes that list the only allowlist that applies. She tries three things.

First she opens a project whose `.mcp.json` file lists an unapproved server. It doesn't load, because a server in `.mcp.json` loads only if it matches the list. Next she runs `claude mcp add` for another unapproved server, and the command refuses it. Then she checks Claude in Chrome, which isn't on her list, and the allowlist hasn't blocked it.

That third result is expected. Servers built into Claude Code, such as Claude in Chrome, skip the allowlist. To block a built-in server, Lena has to add a `deniedMcpServers` entry for it.